# Design note: guards around unattended work in Claude Code

Several Claude Code releases from July 2026 tightened what a session could do, or could treat as approved, without a person stepping in. Three of the changes concerned auto mode, the permission mode that uses a permission classifier.

## The session record

A transcript file records a session. Version 2.1.205 (July 8, 2026) introduced an auto mode rule that blocked tampering with session transcript files. The same release addressed false approvals: notifications from background tasks began to state explicitly that no human input had occurred. The purpose was to keep a fabricated approval inside the transcript from being acted on.

## Deletion with an unknown target

Consider this command:

```bash
rm -rf "$BUILD_DIR"
```

What it removes depends on the value of the variable. With 2.1.205, auto mode was improved to ask before running `rm -rf` on a variable that it could not resolve from context.

## Moving into another worktree

A git worktree is an additional checkout of a repository. In version 2.1.206 (July 9, 2026), `EnterWorktree` started asking for confirmation before entering a worktree located outside the project's `.claude/worktrees/` directory. A much later release, 2.1.361 (January 6, 2027), added a "don't ask again" option to that prompt in the terminal.

## Where auto mode takes its configuration

Version 2.1.207 (July 11, 2026) ended the reading of `autoMode` from `.claude/settings.local.json`, a file that sits inside the repository. The place named for the setting instead was `~/.claude/settings.json`.